A market researcher reopens last week's chat with an analyst bot and asks a follow-up. Will the bot still know what it dug up earlier, and where did the old messages come from?

In the Chat SDK × Claude Managed Agents quickstart from anthropics/claude-quickstarts, the Managed Agents API is the entire conversation store, with one session per conversation. The sidebar comes from this call:

```ts
sessions.list({ agent_id })
```

The filter runs server-side, and archived sessions are excluded by default. Opening an old chat calls `sessions.events.list()`, and `src/sessions.ts` turns the `user.message` and `agent.message` events in the session's log back into chat bubbles.

The follow-up works because the session also holds all research context server-side. The analyst remembers what it already researched, even in a replayed chat.